**Would `www.iana.org` pass the example allowlist? What about `notiana.org`?**

The first passes and the second doesn't. Anthropic's example `is_allowed()` (TypeScript `isAllowed()`) for the beta SDK browser toolset accepts a host that equals an allowed name or ends with `.` plus that name. `notiana.org` lacks the dot. The function permits `example.com`, `iana.org`, and their subdomains over `http` and `https`, plus `about:blank` in any letter case. It's an example and isn't production grade. The Python version:

```python
import re
from urllib.parse import urlsplit

ALLOWED_HOSTS = ("example.com", "iana.org")
SCHEME_PREFIX = re.compile(r"[a-z][a-z0-9+.-]*:", re.IGNORECASE)

def is_allowed(url: str) -> bool:
    if url.lower() == "about:blank":
        return True
    with_scheme = url if SCHEME_PREFIX.match(url) else f"https://{url}"
    try:
        parts = urlsplit(with_scheme.replace("\\", "/"))
    except ValueError:
        return False
    host = parts.hostname or ""
    listed = any(host == name or host.endswith(f".{name}") for name in ALLOWED_HOSTS)
    return parts.scheme in ("http", "https") and listed
```